For a coding assistant written in Python, a developer wants Claude Sonnet 5 to write the code while Claude Opus 5.6 weighs in on the design. She is unsure where a second model name belongs in a request that normally has only one.

The advisor tool, a beta feature of the Claude API, takes two model IDs. The top-level `model` is the executor, which generates the response. The `model` inside the tool definition is the advisor, which supplies strategic guidance when the executor asks. The call goes through `client.beta.messages.create` with the beta header in `betas`:

```python
client = anthropic.Anthropic()

response = client.beta.messages.create(
    model="claude-sonnet-5",
    max_tokens=16000,
    betas=["advisor-tool-2026-03-01"],
    tools=[
        {
            "type": "advisor_20260301",
            "name": "advisor",
            "model": "claude-opus-5-6",
        }
    ],
    messages=[
        {
            "role": "user",
            "content": "Build a concurrent worker pool in Go with graceful shutdown. Keep it brief.",
        }
    ],
)
```

Here `claude-sonnet-5` executes and `claude-opus-5-6` advises.